One link value can select two different Claude Code permission modes in the Claude mobile app. For a cloud session on cloud infrastructure it selects Accept edits, while for a Remote Control session running on the person's own machine it selects Manual. That value is `mode=code` on `https://claude.ai/code/new`, and some Android accounts disregard it. To select Plan mode instead, use the other accepted value, `mode=plan`. Neither value has an effect when the app is absent and a browser opens the link.

```text
https://claude.ai/code/new?repo=acme/web-gateway&mode=code
```